No cron jobs: that is the rule on the serverless team behind a plant-identification app. They want a function to react when Anthropic writes a file asking them to investigate messages, and they can't touch the bucket's settings.

For an Amazon S3 Case bucket in Enterprise Frontier Safeguards (beta) on Claude Platform, AWS CloudTrail provides this without changing the bucket:

1. Turn on CloudTrail data events for `review-cases/` (Safety Cases) and `review-notices/` (Safety Notices).
2. Create an Amazon EventBridge rule that matches both `PutObject` and `CompleteMultipartUpload`.

A match doesn't always mean a new case. Anthropic can overwrite a Safety Case file, for example when the case closes, so the rule can match the same file more than once. The function should fetch the file and read `status`, where `status.type` is `open` or `closed`, before notifying anyone.